The `appointment-reminders` component belongs to Zapier for Home Services, a plugin in the Claude marketplace. It texts customers a reminder ahead of their visit, and the message includes the arrival window and the technician. The details come through Zapier from the schedule in Jobber, Housecall Pro, ServiceTitan, ServiceM8 or Workiz. According to the plugin's listing, reminders can go out once or every evening.